A balanced, in-character reply is what the sample run prints in the Claude and MongoDB RAG tutorial of the Claude Cookbook, published March 6, 2024, where the request names `claude-opus-5-5`. For a question about the best tech stock, Claude lists points in Alibaba's favor (an investor's endorsement, strong market position and growth potential) and then points against it (regulatory risks, competition and geopolitical tensions). It also cautions that the information rests on limited data points. The phrase "As a venture capital tech analyst" introduces the recommendation, and that role comes from the system prompt.